# How to add a local MCP server in Claude Desktop on 3P

Claude Desktop on 3P (the third-party deployment of the app) reads administrator-defined MCP servers from the `managedMcpServers` list. These steps add a server that runs as a program on each user's computer.

**1. Choose the transport.** The `transport` field tells the app how to connect: HTTP, legacy SSE or a local command. A fourth option, policy-only, opens no connection and only sets the tool policy of a plugin's server. For a local program, `transport` is required and must be `stdio`. The in-app configuration window labels this choice **Local command (stdio)**.

**2. Describe the launch.** Put the absolute path of the executable in `command`, one argument per array entry in `args`, and environment variables in `env` as name-to-value pairs. You may omit `command` only if `platformOverrides` supplies one for at least one operating system.

**3. Handle operating-system differences.** Settings under `platformOverrides.win32`, `platformOverrides.darwin` or `platformOverrides.linux` replace the entry's own on Windows, macOS or Linux. Anything you leave out there keeps the entry's value.

```json
{
  "name": "wiki",
  "transport": "stdio",
  "command": "C:\\Tools\\wiki-mcp.exe",
  "args": ["--space", "engineering"],
  "env": { "LOG_LEVEL": "info" },
  "platformOverrides": {
    "darwin": { "command": "/usr/local/bin/wiki-mcp" }
  }
}
```

Macs run the second path with the same `args` and `env`. Older app versions ignore `platformOverrides`, so keep the Windows values in the entry itself until all devices are updated.

**4. Check how the entry is delivered.** The fields `command`, `args`, `env` and `envHelper` need consent. When a bootstrap server delivers them, they apply only after the user approves, unless machine-scoped device management set that bootstrap server's address. The `trustBootstrapDelivery` key overrides this default. Values from an MDM profile, the local configuration file or the Enterprise Admin Console apply without approval.